**In the Claude Code Migration Kit's survey build step, does Claude read the compiler output and decide for itself what to fix?**

It doesn't. The prompt, `prompts/05-survey-build.md`, takes judgment out of that step. Claude is told to use a workflow and run one scripted survey build, meaning `[build command]` over everything, once. It then parses the diagnostics into a machine queue: a TSV (tab-separated values) file holding file, module, error code and message. That queue is sliced by module, at the granularity you set in the `[module]` placeholder, and ordered leaves-to-root according to the dependency map. The prompt states the rule this way: "The error list is the queue; nobody re-derives it by judgment."